A thread showing `running` while a message sits unanswered may be waiting for advice in Claude Managed Agents (beta): the status doesn't change during a consultation, and a message can be held until the advice comes. The consulted party is an advisor model. Sessions with async tools support advisors, and they support defined outcomes too, with the limit that async tools cover neither the advisor's thread nor an outcome evaluation's thread.